An internal helpdesk bot needs to open tickets in a private system that demands a bearer token. Its developer established an encrypted route from Claude to that system and assumed the route also logged in, so she left the token out.

The route is an MCP tunnel on Claude Platform (research preview), which reaches private Model Context Protocol (MCP) servers. A tunnel delivers encrypted traffic to the server but never authenticates to it. This holds for Claude Managed Agents and the Messages API alike.

When the upstream MCP server, here the ticketing server behind the tunnel, requires OAuth or a bearer token, provide that credential as you would for any other MCP server. It is independent of the tunnel. In the Messages API, the MCP connector (a beta that takes remote servers in the `mcp_servers` array) offers the `authorization_token` option for this, and her ticketing token belongs there.